A travel startup's engineer is reviewing two Claude Messages API calls. The first passes a weather lookup function for trip planning, and the second only rewrites hotel blurbs and passes no functions. Neither says whether Claude may call anything, and she wonders what behavior each one gets.

The setting in question is `tool_choice`, and its default depends on whether the request supplies tools. When tools are provided, the default is `auto`, so Claude determines for itself whether to call one. When no tools are provided, the default is `none`, under which Claude can't call tools.

Her trip-planning request therefore behaves as if it contained this line, in the Python SDK's form:

```python
tool_choice={"type": "auto"}
```

Her blurb request runs under `none`. She needs to set the parameter only to get something different, such as blocking calls in a request that does include tools.